**Is it safe to rewrite old messages between Claude Fable 5.2 requests?**

*Our harness assembles `messages` itself and has always tidied up earlier turns between calls. Anything to watch for when we move from Claude Opus 5?*

Yes: make the history append-only, adding new turns and leaving earlier ones alone. On Claude Fable 5.2, editing earlier messages, rebuilding `system` or `tools`, or compacting on the client invalidates the thinking blocks that follow the changed content. Sending an invalid block back yields a 400 error, or the API drops the block if `prefix_mismatch_behavior` is set to `"drop_block"`.

Since your code builds the array, test it against `claude-fable-5-2` before migrating, and fix each `prefix_binding_mismatch` entry that the test turns up.